Ski resort condition reports feed a trail map that understands only three statuses. Free-text replies such as "mostly open" break the map, so the developer keeps a lookup table of synonyms.

With structured outputs on the Claude API, which tie the reply to a JSON schema, `enum` lists the allowed values and `const` pins a single one. On a model such as claude-opus-5-6, the output matches them exactly.

```json
{
  "type": "object",
  "properties": {
    "status": { "type": "string", "enum": ["open", "closed", "hold"] },
    "report_version": { "type": "integer", "const": 2 }
  },
  "required": ["status", "report_version"],
  "additionalProperties": false
}
```

The values may be strings, numbers, booleans or nulls and nothing else. Listing whole objects in the enum, such as a status paired with a map color, counts as a complex type and returns a 400 error. Claude 5.5 and earlier models follow different rules and limits in some respects.